The Foundry resource and project chosen for the Claude Security GitHub Action on Microsoft Foundry must be in a region that serves Claude, East US 2 being one example. The name and region are worth checking, since the portal can pick its own. The job's role can call every model in that resource. If nothing else uses the resource's API keys, they should be turned off with `disableLocalAuth`.